**Clearing the Claude for Android cache**

The Claude for Android cache is cleared from the phone's device settings. The steps are:

1. Open the device's app settings and select "Claude" from the list.
2. Select "Storage & cache."
3. Tap "Clear cache."

This procedure is a suggested fix when sharing options don't appear for messages or emails that Claude has drafted.